**Q: My understanding is that the Common Room watchlist skill won't create a segment in my workspace without asking. Have I got that right?**

You have. When a watchlist is defined by filters, the skill tells Claude to offer to save it as a Common Room segment using commonroom_create_segment, and to do so with the seller's approval. Two reasons are given for saving it: the list stays current, and later runs can start from it. If a saved watchlist segment already exists, the skill reuses that one. This is part of Step 0, where the watchlist of accounts, champions or both gets defined.